The unprefixed model ID `claude-opus-4-7` names Claude Opus 4.7 wherever the following platforms are used: the Claude API, Microsoft Foundry, Claude Platform on AWS, Claude Models on Google Cloud (Google managed), and Claude Models on Google Cloud (Anthropic managed).

```text
claude-opus-4-7
```

Amazon Bedrock is the exception. It uses `anthropic.claude-opus-4-7`, and Amazon Bedrock (bedrock-runtime) uses `global.anthropic.claude-opus-4-7`. Claude Platform on AWS is a separate platform from those two and keeps the plain form.